**Q: A colleague told me the CodeRabbit plugin for Claude Code will always fix whatever it finds, no exceptions. Is that accurate?**

Not quite, because the ability has a condition attached. The CodeRabbit plugin for Claude Code can automatically apply the fixes that it recommends, but the Claude marketplace listing ties this to the availability of code generation instructions. In the listing's words, the plugin "can automatically apply recommended fixes when code generation instructions are available." Your colleague is right that the plugin goes beyond reporting problems and can make changes, but automatic fixing is stated only for cases where those instructions exist.